**Trajectory requirements in a grader**

A trajectory requirement is a grading condition on the route a model took: one exact tool-call sequence, a particular phrasing or a specific intermediate step. In an eval of a Claude application or agent, such a condition fails any model that solved the task in a different valid way. The grader's job is narrower. It confirms that the answer is correct and appropriately grounded, and it leaves the trajectory open. The rule is summed up as grading outcomes, not paths.